Every night, a job written by Odile, a site reliability engineer, fetches the full version history of a list just to see whether anything is new. She wants a smaller check that tells her when her stored copy is out of date.

Her platform uses eligibility lists from the beta User Profiles API of the Claude API, and Anthropic has approved it to call these endpoints, which only approved platforms can do. The check uses the List Eligibility Lists endpoint:

```
GET /v1/user_profiles/eligibility_lists
```

It lists the versions of the eligibility list that `policy` names, newest first. Sending `limit=1` therefore returns the newest version alone. Odile compares its `id` with the `id` of the version she holds. Matching IDs mean that her version is the newest, and a different `id` means that the newest version has changed.